**Add from GitHub**

**Add from GitHub** is the option in a Claude chat's **+** menu for adding a repository to the conversation. It appears only after your GitHub account is connected to Claude. To make the connection, open the GitHub integration's page at https://claude.ai/customize/connectors/integration-github and select **Connect** or **Add**, depending on which one the page shows for GitHub. On Team and Enterprise plans, connecting is possible only while GitHub is turned on for your organization.